**Requests to `www.google.com` and `*.gstatic.com` from the desktop app**

Traffic from Claude Desktop on third-party (3P) to `www.google.com` or `*.gstatic.com` can come from icon fetches, which retrieve icons for connectors and sites. These belong to a group of connections that also includes the sandboxed iframe pages used to display artifact previews and MCP App widgets, and some of the group's requests go to third-party hosts instead of Anthropic. One key in managed configuration stops all of them: `disableNonessentialServices` with the value `true`.